**Do Claude Code status lines have to be written in Bash? And how does a Bash one even read JSON?**

Bash isn't required. Claude Code's example status line scripts are provided in Bash, Python, and Node.js, and each does the same job: read the session JSON from stdin and print the text to display. The Bash versions capture all of stdin in a variable with `input=$(cat)`, then rely on `jq`, a JSON parser, to pull out each field. This minimal script prints the model's display name:

```bash
#!/bin/bash
input=$(cat)
MODEL=$(echo "$input" | jq -r '.model.display_name')
echo "[$MODEL]"
```

Storing stdin in `input` lets you pipe it to `jq` once for every field you want.